**Q: If I type something like "Jane Smith, VP Engineering, Notion" into Apollo's enrich-lead skill, what does Claude pull out of it?**

The first step of the Apollo plugin's enrich-lead skill tells Claude to extract every identifier available in your input. It lists five kinds:

- first name and last name
- company name or domain
- LinkedIn URL
- email address
- job title

The job title has a particular role: the skill says to use it as a matching hint. For your example, the parse gives Jane as the first name, Smith as the last name, Notion as the company name, and VP Engineering as the title hint. Had you added a LinkedIn URL or an email address, the skill would have Claude extract those too.